`rustls`, `log` and `managed-agents` are the three default Cargo features of the `anthropic` crate, Anthropic's public beta Rust SDK for the Claude API. `rustls` gives the default HTTP client TLS through rustls, using aws-lc-rs as the crypto provider, and it turns on the `reqwest` feature. `log` forwards the crate's events to the `log` crate if no `tracing` subscriber is installed. `managed-agents` enables the Managed Agents methods of `client.beta()`. A plain install brings in all three:

```sh
cargo add anthropic
```